The computer use tool version `computer_20250124` widened the set of commands available through the Claude API when it was released on February 24, 2025. Its new command options included `hold_key`, `left_mouse_down`, `left_mouse_up`, `scroll`, `triple_click` and `wait`. A request could use this version only with the `computer-use-2025-01-24` beta header, which the tool required.